Allowing Claude Code plugin marketplaces from a single GitHub owner and a single internal host takes two source objects in an array. One is a `github` source with a wildcard `repo` (v2.1.223 or newer), and the other is a `hostPattern` regular expression. That array is the value of `strictKnownMarketplaces`, and the blocklist `blockedMarketplaces` uses the same array-of-sources shape.

```json
{
  "strictKnownMarketplaces": [
    { "source": "github", "repo": "your-org/*" },
    { "source": "hostPattern", "hostPattern": "^git\\.example\\.com$" }
  ]
}
```